**The toughest tasks in our eval are the ones I'd like to skip. Is it OK to leave them out of the first rough comparison of Claude configurations?**

Keep them in. A latency sweep does begin with a quick first pass on only part of the eval, screening configurations (combinations of Claude model, effort level and thinking setting), but that subset has three requirements. It is stratified, it holds enough tasks for the latency percentile you're measuring, and it retains the hardest tasks.

The subset is also not picked on the fly. It goes into the decision rules written down before the first comparison, together with the margin under the quality bar that drops a configuration, so no rule is chosen after seeing its result.